Sam writes automation for a publishing house, and an everyday word in his prompts about editorial processes kept being read by Claude Code as a request for a large multi-agent run.

The word was "workflow", then the trigger keyword for dynamic workflows, in which Claude orchestrates tens to hundreds of background agents. Claude Code 2.1.157, released May 29, 2026, gave Sam two remedies. A "Workflow keyword trigger" setting in `/config` stopped the word from triggering a dynamic workflow. For a single prompt, pressing backspace right after the trigger keyword dismissed the workflow request, the same as alt+w, instead of deleting a character.

Version 2.1.160 (June 2, 2026) later renamed the trigger keyword from `workflow` to `ultracode`. After that, "workflow" no longer triggered a run, asking for one in your own words still worked, and the keyword was highlighted in violet in the prompt input.